**Q: My sandboxed build needs Docker. Any downside to letting srt reach `/var/run/docker.sock`?**

There is a serious one. In Anthropic Sandbox Runtime (srt), the `allowUnixSockets` configuration lets sandboxed processes use the local IPC sockets you allow, and it can inadvertently grant access to powerful system services, which could lead to sandbox bypasses. The Docker socket is the example the srt README gives: allowing `/var/run/docker.sock` would effectively grant access to the host system through exploitation of that socket.

The README lists this under privilege escalation via Unix sockets and encourages users to consider carefully any Unix socket they allow through the sandbox, whether it belongs to Docker or another service.